**Does an MCP tunnel hide tool results from Anthropic's CDN?**

We use tunnels in Claude Enterprise, and a teammate says this means tool data and secrets are invisible to the content delivery network everywhere. True?

**Answer:** Your teammate is mistaken. Between a member's app and Anthropic, tool arguments and results travel through the CDN like any other Claude request or response, and the CDN can read them on that hop.

Credentials that you send to Anthropic are readable by the CDN too. Examples are a token for your MCP server and an OAuth client secret.

The tunnel's TLS session protects only the next hop, from Anthropic to your proxy. There, a CDN that just forwards or logs traffic can't read the MCP requests or the credentials in them.